**Backend engineer here. With an API service wrapping our Claude support agent, do we still need to budget for front-end work?**

Yes, plan for a web interface. Integrating Claude into a support workflow can be approached in two steps, and the API wrapper that exposes your code as an HTTP service is only the first. The second is to build a web interface: a user-friendly web UI for interacting with the Claude-powered agent. That UI is what customers use to reach the agent. If you stream responses, the front-end budget should also cover handling incoming chunks of text and displaying each chunk as it arrives, which simulates real-time typing.